**Workable MCP server: which tools read candidate info?**

Six of the tools shown in the Workable listing on the Claude marketplace retrieve candidate information:

- `get_candidates`
- `get_candidate`
- `get_candidate_activities`
- `get_candidate_activity`
- `get_candidate_offer`
- `get_disqualification_reasons`

Candidates and candidate activities each come as a plural and singular pair, while the offer tool and the disqualification reasons tool stand alone. All six belong to the Workable MCP server, which connects an AI assistant directly to Workable and, according to the listing, has 40+ tools in total.